On his first morning at a catering-quote startup, a junior developer is asked to try Claude on the company's Azure setup. He can sign in to Azure, and he wonders whether that alone lets him send requests.

Signing in is not the whole list. Claude in Microsoft Foundry has three required prerequisites:

- An active Azure subscription.
- Access to the Foundry portal at https://ai.azure.com/.
- An Azure role-based access control (RBAC) role for the Foundry resource, such as **Foundry User** or **Cognitive Services User**.

The resource is the Foundry object that holds security and billing configuration and contains the Claude deployments. He therefore asks whoever administers Azure for one of those roles on that specific resource. The Azure CLI is optional, and it is used for getting Microsoft Entra ID tokens.